Setting a task budget on a Claude API request in Java happens in the request's output configuration, on the beta endpoint `client.beta().messages()`. The Java SDK nests the calls three deep: `.outputConfig(...)` on the request takes the config started with `BetaOutputConfig.builder()`, whose `.taskBudget(...)` call takes the budget started with `BetaTokenTaskBudget.builder()`. Since this is a beta feature, the request class is the `MessageCreateParams` in `com.anthropic.models.beta.messages`.